Priyanka maintains a logistics company's monorepo and keeps a folder of shell scripts beside her Claude Code sessions. One script fetches shipment records over the network, another reads local config files, and a third runs every few minutes. She copies their output into the chat by hand and wants Claude Code to do that work itself.

A Claude Code mod fits, through the mods API. That API is the set of methods a mod calls to act: add commands and tools, call a model, run work on a timer between events, message other sessions, and reach the file system, processes and the network.

A mod divides its work into two parts. Events, such as `session.start` or `command.run`, decide when one of the mod's hooks runs. The mods API is what the hook calls once it is running, and every hook receives it as its first argument, `$`.